Claude Models on Google Cloud (Google managed) offers Claude Sonnet 5.6 through global and multi-region endpoints, but not through regional ones. A deployment of Claude Sonnet 4.6, Claude Sonnet 4.5, Claude Sonnet 4 or Claude Haiku 4.5 that points at a regional endpoint therefore needs its endpoint changed as well as its model when it moves to Claude Sonnet 5.6.